Hana, an observability engineer at a travel booking site, has spent a month trying out monitoring tools. She pointed Claude spans at several trial collectors, switched off the ones she disliked, and now plans to add the production collector. She counts six active ones and four switched off, and assumes she has room.

She doesn't. In the Claude API, where telemetry destinations are among the beta organization endpoints, an organization can have at most 10 destinations, and disabled ones count toward that limit. Six enabled plus four disabled already makes 10.

A second detail affects her timing. A telemetry destination is a registered OpenTelemetry endpoint that receives spans, and one created with `POST /v1/organizations/telemetry_destinations` starts in state `enabled`. There is no separate step to turn it on, so her production collector should be ready when she registers it.